Primed reasoning is the third of three technologies behind Netomi's Agentic Digital Experience (ADX), which adapts a brand's website to each customer. It works through much of a brand's complexity in advance and keeps the conclusions in the digital world model, Netomi's structured graph of the brand's products, content, policies, and actions. Netomi CEO Puneet Mehta explains the rationale this way: much of what a model needs to understand about a brand stays the same from one customer to the next, so it need not be reasoned through billions of times.